**I'm new to the Anthropic Terraform provider. My deployment has a GitHub repo attached, and I'd like to see which repo it is and which directory the agent finds it in. What can I read?**

The `anthropic_beta_deployment` data source reports this in its `resources` list, which covers the resources attached to sessions created from the deployment. A `resources.github_repository` entry has three read-only attributes. `url` holds the GitHub URL of the repository, so it tells you which repo is attached. `checkout` describes the branch or commit to check out. `mount_path` is the location in the container, and it defaults to `/workspace/<repo-name>`. A repository named `docs-site`, for example, has a default mount path of `/workspace/docs-site`.